**Q: Diagonalization arguments. What should a verifier check first?**

The quantifiers. Pattern 35 in the math-olympiad plugin's verifier_patterns.md, "Count quantifiers before diagonalizing", applies when a proof sets out to "diagonalize against class C using property P". Before accepting that step, the verifier asks whether certifying P is an ∃-statement ("there exists") or a ∀-statement ("for all").

To run the check, write the diagonalization as a formula and count the alternations, meaning the switches between ∀ and ∃. If describing the witness needs ∀∃, the argument has jumped a level in the hierarchy. The pattern's example is a diagonalizer against small circuits that lands in Σ₂ instead of NP.